# Design Note: Configuration Instead of Code in the Agent SDK Workshop Breakouts

The breakouts in `02-breakouts` of Anthropic's `anthropics/agent-sdk-workshop` repository let a participant build an agent for a chosen use case without writing code. The parts already exist. What remains for the participant is picking among them, writing prompts that instruct the result, and iterating fast. Three pieces support that design.

**A library of pre-built components.** The parts come in two kinds.

| Kind | Options |
|---|---|
| Tool categories | `schedule`, `knowledge`, `support`, `ops`, `code`, `memory` |
| Sub-agents | `researcher`, `summarizer`, `classifier`, `verifier`, `writer`, `procedure_runner` |

**A two-step loop.** Component picks and the system prompt live in the Python file `config.py`. The participant edits that file and then runs the breakout by name:

```
./workshop breakout <name>
```

**A translation step.** The config has to become options for the Agent SDK, and `_build_options()` in `_shared/agent_base.py` does that job. Its pattern matches that of `build_options()` in `01-guided-demo/agent.py`, which belongs to the workshop's guided demo. Reading the two side by side is the suggested way to understand the plumbing.

The `freeform/` breakout shows the design in its most open form. It is a blank canvas with the whole component library available, and it is meant for participants who arrive with their own use case. Such a participant works exactly as in any other breakout, choosing from the six tool categories and six sub-agents in `config.py`, writing a system prompt and running the command above.